**A brand-new AWS account, valid credentials, and Claude Platform on AWS rejects 100% of calls with "Outbound web identity federation is disabled for your account". Did our subscription break?**

That message points at a one-time account step that hasn't been done yet, and it is the most common setup error on Claude Platform on AWS. The gateway takes your request, calls `sts:GetWebIdentityToken` server-side, and mints a JWT that it forwards to Anthropic. The STS capability behind that call is disabled by default on every AWS account, so until someone enables it, every request returns the same error. Turn it on once for the account:

```bash
aws iam enable-outbound-web-identity-federation
```